Priya runs analytics operations at a furniture retailer. She wants her team's @claude agent to work with the company's data warehouse, and she needs to know where the details of talking to it over HTTP are written down.

Anthropic's claude-tag-plugins repository on GitHub holds plugins that connect @claude to common SaaS services. Each service is its own plugin, so a workspace can connect exactly the services it uses. The Snowflake plugin includes a skill named snowflake-api, and its file `snowflake/skills/snowflake-api/references/api.md` is an endpoint reference for the Snowflake SQL API v2. It gives the base URL as:

```
https://${SNOWFLAKE_ACCOUNT}.snowflakecomputing.com
```

Priya replaces `${SNOWFLAKE_ACCOUNT}` with her account value. The reference covers endpoints, request and response bodies, result metadata and partitions, bindings, session parameters and multi-statement requests. It points to the official docs at `https://docs.snowflake.com/en/developer-guide/sql-api/`.